Understanding how people use an AI product calls for looking at usage data, which raises the question of how users and customers stay protected. Anthropic's approach is to analyze the data in aggregate and in a way that preserves privacy, so that significant trends and behaviors become visible while individual privacy and customer confidentiality remain intact. One system that does this work is named Clio. A separate, safety-focused variant of it follows different rules, since its results can be tied to individual accounts.